Two kinds of records fare differently when a Claude Platform organization switches off the API behind its Activity Feed. Events showing that Anthropic personnel viewed your data (`anthropic_access`, from Access Transparency) continue to be recorded, and they become readable again after the API is re-enabled. Everything else the organization does during the gap goes unrecorded and is unrecoverable. The API in question, required for reading those events at all, is the Compliance API.